**Can Claude Opus 4.5 draw a chart for me if I give it a photo of a table? And are there size limits?**

Claude Opus 4.5 can accept the photo, but it can't return a picture. Its inputs are text and images, and its output is text only, so whatever it produces from your table comes back as text.

Two limits matter for size. The context window of Claude Opus 4.5 is 200K tokens, which is roughly 150k words. Its max output is 64K tokens, a limit that applies to the synchronous Messages API. If you're starting something new, note that Claude Opus 4.5 is deprecated, with retirement on January 22, 2027, and Claude Opus 5.6 is the recommended replacement.